A security administrator at a medical billing company learns that the Primary Owner will soon apply the HIPAA configuration, an organization setting on Claude Enterprise plans. He has to prepare staff computers for local Cowork sessions and doesn't know which desktop settings to start with.

Anthropic's sample Claude Desktop policy for Cowork (local mode) gives him a first draft. A Claude Desktop policy is a set of settings that a device management tool installs on each macOS or Windows computer. The sample sets four keys:

- `forceLoginOrgUUID`: the organization ID
- `isLocalDevMcpEnabled`: `false`
- `isDesktopExtensionEnabled`: `false`
- `otlpContentCapture`: `[]`

Anthropic recommends the sample as a starting point only. His organization remains responsible for deciding what its own environment needs and for confirming that its configuration meets those needs.